An event planner, Gabriel, is writing a Claude Code plugin command that adds to-do items in Asana. He wants to approve that action ahead of time, in the command file itself.

The plugin-dev toolkit's mcp-integration skill covers this in its tool-usage reference, under pre-allowing tools. A command lists the full names of MCP (Model Context Protocol) tools in the `allowed-tools` array of its frontmatter, the block between `---` lines at the top of the file:

```markdown
---
description: Create a new Asana task
allowed-tools: [
  "mcp__plugin_asana_asana__asana_create_task"
]
---
```

If Gabriel's command also has to search tasks and fetch a project, the extra names go in the same array, separated by commas:

```markdown
---
allowed-tools: [
  "mcp__plugin_asana_asana__asana_create_task",
  "mcp__plugin_asana_asana__asana_search_tasks",
  "mcp__plugin_asana_asana__asana_get_project"
]
---
```

Each entry is the complete name, including the plugin and server parts.